Three small things bother Ingrid, a firmware engineer, when she works in Claude Code. Her fingers expect Vim motions while she types a prompt. She is colorblind and works on a light background. The hints that rotate on screen while she waits pull her attention away.

Each has its own key in Claude Code's settings. Ingrid puts them in `~/.claude/settings.json`, the personal file that applies to every project she opens:

```json
{
  "editorMode": "vim",
  "theme": "light-daltonized",
  "spinnerTipsEnabled": false
}
```

Setting `editorMode` to `"vim"` gives Vim keybindings in the prompt. The `theme` value `"light-daltonized"` selects the colorblind-friendly light theme. With `spinnerTipsEnabled` set to `false`, the tips that rotate under the spinner are hidden. Everything else keeps its default, and the file must stay free of comments because Claude Code doesn't accept them.